**HRESULT 0x80073CF6 in Claude Desktop for Windows**

"Installation failed: AddPackage failed with HRESULT 0x80073CF6" means an earlier Claude install or update didn't finish cleanly and left the package partially registered. Restart the device, then run the current installer elevated. If the same error returns, contact Support and include `ClaudeSetup.log` from the user's Temp folder.

Warning: on a device in this state, the installer's automatic repair removes the previous package's local app data, including app settings, the saved sign-in, and files saved only inside Cowork. Chat history and files in the user's own folders aren't affected.